**Scope of assertions in Agent Skill evals**

Assertions, the verifiable pass/fail statements attached to an Agent Skill's eval test cases, should be reserved for things that can be checked objectively. Not every quality of an output needs one. Writing style, visual design and whether the output "feels right" are hard to decompose into pass/fail checks, so they are better caught during human review, when a person looks at the actual outputs alongside the grades.